To stop bad configurations at startup, the developer of a subtitle-translation service on Amazon Bedrock (bedrock-runtime) is writing an allowlist. The service changes style rules while an episode is being translated, and it should refuse to boot on a model that cannot take new operator instructions partway through.

Those rule changes are mid-conversation system messages: entries with `role` `"system"` appended to `messages` in the Messages API. Twelve models support them on Amazon Bedrock (bedrock-runtime):

- Claude Fable 5.2, Claude Fable 5.1, Claude Fable 5
- Claude Mythos 5.2, Claude Mythos 5.1
- Claude Opus 5.6, Claude Opus 5.5, Claude Opus 5, Claude Opus 4.8
- Claude Sonnet 5.6, Claude Sonnet 5.5
- Claude Haiku 5.5

The startup check should cover the call path too, because all twelve work through InvokeModel and not Converse. A model outside the list needs a migration or the top-level `system` field.